**Is `/goal` only for the interactive terminal?**

No. Claude Code's `/goal` command, which sets a completion condition and keeps Claude starting new turns until a model judges that condition met or impossible, also runs in three other places: non-interactive mode, the desktop app, and Remote Control.

In non-interactive mode you pass the command through the `-p` flag, and the goal's loop runs in one invocation:

```bash
claude -p "/goal CHANGELOG.md has an entry for every PR merged this week" --permission-mode auto
```

Keep in mind that setting a goal leaves your permission mode unchanged. The example adds auto mode, which approves tool calls within a turn, so that Claude can edit files.